Before each screening, customers of an outdoor cinema ask its chat assistant whether to bring a jacket. The developer has a Python function that reports conditions and wants Claude to use it with as little glue code as possible.

The Anthropic Python SDK has tool helpers for this, and the pattern takes three steps. Decorate the function with `@beta_tool`. Pass it in `tools` to `client.beta.messages.tool_runner`, which sits under the beta namespace and handles tool calls automatically. Then loop over the runner.

```python
import json
from anthropic import Anthropic, beta_tool

client = Anthropic()


@beta_tool
def get_weather(location: str) -> str:
    """Get the weather for a given location.

    Args:
        location: The city and state, for example, San Francisco, CA
    """
    return json.dumps(
        {"location": location, "temperature": "68°F", "condition": "Sunny"}
    )


runner = client.beta.messages.tool_runner(
    max_tokens=1024,
    model="claude-opus-5-6",
    tools=[get_weather],
    messages=[{"role": "user", "content": "What is the weather in SF?"}],
)
for message in runner:
    print(message)
```

Each pass through the loop sends one API request.